Recurring agent work that needs a repository or an uploaded file can't be set up as a scheduled deployment on self-hosted Claude Managed Agents. The server takes memory stores as the only kind of resource for this feature, and user messages as the only kind of initial event. For work within those limits, point the client at the server first, then follow the hosted service's procedure for creating a scheduled deployment.